Before a computed deadline is relied on to terminate or renew a contract, a licensed attorney checks it against the signed agreement and any amendments. That step exists because contract lifecycle management (CLM) metadata can be wrong about cancel-by dates and renewal terms: a signed amendment may never have been re-ingested, the effective date may differ from the signature date, or the auto-renewal mechanics may be mis-tagged. The requirement appears among the pre-deployment warnings in the README of Renewal Watcher, the managed-agent template in anthropics/claude-for-legal.